**Q: What would stop an Access Transparency event from being quietly edited or dropped later, and how would we even notice?**

Check your organization's transparency log, a beta feature. It is an append-only, signed record of your Access Transparency events, which track human access to covered content by Anthropic personnel and preservation of that content. Each event recorded after the log is created is also committed to it, so events from before that point are outside this guarantee. The log provides inclusion and consistency proofs, and you detect tampering by verifying them on your own infrastructure, independently of Anthropic's serving systems. The events still arrive through the Compliance API Activity Feed. The log makes them tamper-evident, meaning that alteration can be detected.